Before the season opens, a ski resort's developer starts throwaway chats just to dictate lift schedules to the guest-services agent so that it saves them. Fixing a wrong note takes yet another chat.

No session is needed. Memory stores, the beta Claude Managed Agents feature for text documents that persist across sessions, can be managed directly through the API. That suits seeding a store before any session runs, correcting bad memories, and building review workflows. Seeding with the Python SDK:

```python
client.beta.memory_stores.memories.create(
    store.id,
    path="/lifts/schedule.md",
    content="Summit lift opens at 9:00.",
)
```

Create does not overwrite; an existing memory is changed with `client.beta.memory_stores.memories.update()`. Code that sets beta headers explicitly sends `agent-memory-2026-07-22` on memory store calls, and combining it with `managed-agents-2026-04-01` returns a `400` error. On Amazon Bedrock, these requests use `managed-agents-2026-04-01` instead.